**Designing a dashboard that tolerates late and missing labels**

A dashboard of Claude Enterprise cost per code shouldn't treat a just-changed label as an error when reports don't show it, because some hours may pass first. It also shouldn't assume that the per-code totals cover all spend. Usage outside a project isn't reached by a project's labels, and those labels apply in only some Claude products. These are built-in considerations of project tags, the tag key and value pairs such as `cost_code` and `CC-2075` that can be set on claude.ai projects through the beta Admin API.